**A stronger reader and a concrete fix**

Consider an app whose eval failures are hard to interpret and whose prompt is already long. A more capable model than the one being scored can go through the transcripts and suggest what to try, which often pays off. Its suggestion may be a worked example, a snippet of code or a small helper script, if that would steer the app's model better than added instructions. Unless the user objects, both freedoms apply to diagnosis in the `/claude-api hillclimb` workflow for Claude apps.